**The data-explorer template of the Playground plugin**

The Playground plugin for Claude Code creates playgrounds, which are self-contained HTML files in which a user adjusts controls, watches a live preview and copies a generated prompt back into Claude. Its playground skill includes several templates. One of them, data-explorer, is kept in the GitHub repository anthropics/claude-plugins-official at `plugins/playground/skills/playground/templates/data-explorer.md`. It applies when the subject is data queries, APIs, pipelines or structured configuration, and it names SQL builders, API designers, regex builders, pipeline visuals and cron schedules as cases.

The page it describes has three regions. A controls panel occupies the left side. The upper right shows formatted output, which is either syntax-highlighted code or a visual diagram. Below that output sits the prompt area with its "Copy Prompt" button. Inside the left panel, the controls fall into six groups: source/tables, columns/fields, filters, grouping, ordering and limits.

What the user copies is not meant to be the raw query itself. The template tells Claude to frame the prompt as a specification of what to build, and its sample states a SQL query's join, filters, grouping and top-10 ordering in plain language.

Three of the template's example topics show the range of playgrounds that it covers. A SQL query builder covers tables, joins, filters, group by, order by and limit. An API endpoint designer covers routes, methods and a request/response field builder. A data transformation pipeline runs source → filter → map → aggregate → output.